Why does the first question of a game night cost more than the tenth? The maker of a board-game rules helper sends a long rulebook to Claude Opus 5.5 (`claude-opus-5-5`) with prompt caching on and sees this pattern in the logs.

Storing tokens in the cache bills above the ordinary input rate on the Claude API. A write that lasts 5 minutes costs 1.25x the input price, and a write that lasts 1 hour costs 2x. Claude Opus 5.5 lists at $4.00 per million input tokens and $20.00 per million output tokens, so those writes come to $5.00 and $8.00 per million. Later questions read the rulebook back at $0.20 per million tokens, which is 0.05x input. That read multiplier belongs to Claude Opus 5.5. It differs by model, so look it up again after switching.